**Running PowerShell commands natively from Claude Code**

A Windows machine that lacks Git Bash needs no setup for Claude Code to execute PowerShell commands, because that ability is switched on automatically there. Users of macOS, Linux or WSL have to opt in, install `pwsh` at version 7 or later, and make sure their `PATH` includes it. In every case the capability comes from the built-in tool named PowerShell, which is a preview feature.